**`agent.message` events while scripts are open (Managed Agents async tools)**

An `agent.message` event carries the agent's text in Claude Managed Agents, but with async tools not all text produces one. When a response also starts a script or waits for one, its text might have no `agent.message` event. A reply to a `user.message` might also be delayed until a script gives output. While scripts are open, asking for a report makes one more likely. In the Python SDK:

```python
client.beta.sessions.events.send(session.id, events=[{
    "type": "user.message",
    "content": [{"type": "text", "text": "Report your progress so far."}],
}])
```